**A host with webhook-only events and partial skills support**

Webhook-only support for the Model Context Protocol (MCP) Events extension (`io.modelcontextprotocol/events`), combined with partial support for Skills over MCP (`io.modelcontextprotocol/skills`), is what the community-maintained Extension Support Matrix records for ChatGPT. A server that offers events only by poll or push therefore does not match the mode that ChatGPT accepts. The matrix notes that most listed Events implementations follow the draft specification, having been built before SEP-3415 reached Final.